Before wiring a spending report into a dashboard, Tomás, a junior developer at a media startup, wants to look at just a handful of rows to learn their shape. Pulling the full list for a first look seems wasteful.

The `anthropic_effective_spend_limits` data source in the public-beta Anthropic Terraform provider takes three arguments, all optional: `max_items` (Number), `period` (List of String) and `user_ids` (List of String). The one Tomás needs is `max_items`, the maximum number of items to fetch.

```hcl
data "anthropic_effective_spend_limits" "sample" {
  max_items = 5
}
```

When he is ready for the whole report, he can delete the line or set it to 0. In either case, all items are fetched. A value of 0 therefore means "everything," and it does not produce an empty result.